# Decision Guide: UI Toolkit, Meeting SDK or Raw Video SDK

A team adding Zoom video to a web app can choose among three approaches. The Zoom plugin in Anthropic's knowledge-work-plugins repository (partner-built folder) gives time estimates for each in its pre-built video UI guide.

**Choose the Zoom Video SDK UI Toolkit if standard conferencing features are enough.** The guide estimates 1-3 days and low effort, describing it as a drop-in solution. Without building any interface, the app gets a video grid with gallery and speaker views that switch automatically, mute and unmute with device selection and background noise suppression, camera on/off with device selection and virtual backgrounds, and screen or window sharing with annotation.

**Choose the Meeting SDK if the goal is to embed Zoom Meetings.** The estimate is 3-5 days at medium effort.

**Choose the raw Video SDK if the team will build the whole interface.** That path is estimated at 2-4 weeks and high effort.

**If the toolkit later proves too limited, there are two further steps.** The first keeps the toolkit and reaches the SDK beneath it. `getClient()` returns the raw Video SDK client, and `on()` listens to the SDK's raw events, of which the guide counts 80+:

```javascript
const client = uitoolkit.getClient();
uitoolkit.on('user-added', (payload) => {
  // Listen to 80+ raw SDK events
});
```

The second step is a full migration to the raw Video SDK. The guide says the team keeps its JWT generation (the backend code that signs session tokens) and the same session/token architecture, and swaps the toolkit for a custom interface. The plugin's zoom-video-sdk skill contains the migration guide.